Client-side compaction is one of the behaviours that did not survive the step from 0.x to 1.x of the `anthropic` Python SDK. It was removed in favour of server-side compaction, a beta (`compact-2026-01-12`) that the tool runner requests with `betas` and `context_management`. To find the calls that need rewriting, search for uses of `client.beta.messages.tool_runner()` that pass a dict such as `{"enabled": True, "context_token_threshold": 100_000}`. The removed argument that received this dict is `compaction_control`.